The `/mcp` command in Claude Code confirms whether DBHub starts. DBHub is the Model Context Protocol (MCP) server that connects Claude to a relational database. After adding it under the name `db`, run `/mcp` and check that the `db` row shows a checkmark. You can then ask about the database in plain language:

```text
What's our total revenue this month?
```

```text
Show me the schema for the orders table
```